**Which key gets me chats, files and Claude Code sessions from the Compliance API? Where do I make it?**

Use a Compliance Access Key, which has the form `sk-ant-api01-...`. Create it on the API settings page in claude.ai, listed as **API** under **Organization settings**, at `claude.ai/admin-settings/api-access`. This key works with every Compliance API endpoint except parts of the Safety Cases API. It is the key for the Activity Feed, chats, files, projects and sessions, including sessions in apps such as Cowork and Claude Code. It also serves requests for users, organization metadata and organization settings. You can tell it from other Anthropic keys by its prefix: a Console Admin API key starts with `sk-ant-admin01-`, and a Claude API key starts with `sk-ant-api03-`.